To keep her scheduled job stateless, a developer at a brewery inventory service discards everything after each run. She assumes that when she wants to compare the Access Transparency log against last month's state, she can ask Anthropic for last month's signed summary.

She cannot. In the transparency log (beta, read through the Compliance API), that summary is a checkpoint, a signed statement committing to every entry so far, and the API never serves historical checkpoints. A proof from `GET /v1/compliance/transparency_log/consistency?from={size}` always extends to the latest published checkpoint, never to an older one she picks.

The job therefore needs storage. She keeps the checkpoints she is served, and on a later run sends a kept checkpoint's tree size as `from`. Removal or rewriting of an entry is detectable by a verifier who kept a checkpoint covering it.